A team lead writes click-by-click instructions for choosing a Claude Code cloud environment at claude.ai/code. A colleague follows them and replies that her menu looks nothing like the description.

The two are probably seeing different layouts. The environment selector is the first control in the row under the message box on the new-session screen, and where its menu lists environments depends on where the message box sits. When the box is in the middle of the window, environments are in the **Environments** submenu, and the **Default** environment is found by typing its name in the search field at the top of the first menu. When the box is anywhere else, environments are under the **Cloud** heading, and selecting the **More** row reveals the rest of a long list. The lead's instructions should describe both layouts.